**Calling the Deployments API over raw HTTP. What beta value do I need, and does it work outside Anthropic's own API?**

The required beta header is `managed-agents-2026-04-01`. Scheduled deployments, which let an agent start sessions on a cron schedule, are part of Claude Managed Agents and are in beta on every model. Beyond the Claude API, the Managed Agents API offers them on Claude Platform on AWS and on Claude Models on Google Cloud (Anthropic managed), with beta status on all three platforms. In the Python SDK the calls sit under the beta namespace, for example `client.beta.deployments.run(deployment.id)`.